An SSL certificate error that appears on Claude Code's very first attempt is intended: immediate reporting lets the user repair the certificate setup without waiting. An expired certificate, a proxy that inspects TLS traffic and an absent `NODE_EXTRA_CA_CERTS` bundle are typical triggers. A handshake timeout is different because it is transient, and it does get retried. Skipping retries applies to most TLS certificate validation failures, which versions before v2.1.199 ran through every retry in the budget.